# The MCP connector: reaching remote tools from the Messages API

The Model Context Protocol (MCP) is a specification under which a server makes tools available to a model. On Claude Platform, the MCP connector, a beta feature, lets a Messages API request connect straight to remote MCP servers. The developer writes no separate MCP client, because the request itself describes the server.

That description is split across two components. The MCP server definition sits in the `mcp_servers` array and answers the question of where and how to connect: it holds the URL and any authentication. The MCP toolset sits in the `tools` array and answers a different question, namely which of the server's tools are enabled and with what configuration.

```json
{
  "mcp_servers": [
    {
      "type": "url",
      "url": "https://example-server.modelcontextprotocol.io/sse",
      "name": "example-mcp"
    }
  ],
  "tools": [
    {"type": "mcp_toolset", "mcp_server_name": "example-mcp"}
  ]
}
```

In this request fragment, the toolset carries no extra settings, so all of the server's tools are enabled with default configuration. Narrower arrangements are possible too. A developer can allowlist only the tools an application should use, denylist the unwanted ones, or give individual tools their own custom settings.

One request is not confined to one server, since the connector can attach several MCP servers at once. Results are not confined to text either: images such as charts and screenshots can be obtained from MCP tools.

The scope has a firm boundary. The MCP specification defines a wider feature set, and the connector currently implements only one part of it, tool calls.